An MCP client timeout is a setting to add whenever you wrap an MCP server on a self-hosted worker in Claude Managed Agents (beta). Its job is to end a hung call on your terms. If you leave it out, the call turns into an error tool result only when a backstop, meaning a fallback limit, fires. TypeScript workers reach that point after about a minute through the MCP SDK's default request timeout. Python and Go workers reach it after 325 seconds through the worker's tool call limit.